Managed services are what Anthropic advises organizations without a security team to prefer over self-hosting. In "Preparing your security program for AI-accelerated offense," it explains that letting a provider with a security team run the database, authentication and email shifts the patching burden to that provider. Anthropic adds that "The cost of a managed service like this is almost always lower than the cost of one incident."